Judges at a weekend hackathon need help reviewing forty team submissions hosted on GitHub. The organizer, who writes Ruby, knows the address of GitHub's tool server and wonders how to tell an agent about it.

With Claude Managed Agents, that address goes into the `mcp_servers:` array of `client.beta.agents.create`, which declares the MCP servers (external tool servers) that the agent uses. Every entry is a hash with three keys: `type`, set to `"url"`, a `name`, and the `url` itself.

```ruby
agent = client.beta.agents.create(
  name: "Submission Reviewer",
  model: :"claude-opus-5-6",
  mcp_servers: [
    {
      type: "url",
      name: "github",
      url: "https://api.githubcopilot.com/mcp/"
    }
  ],
  tools: [{type: "mcp_toolset", mcp_server_name: "github"}]
)
```

Authentication does not belong in that hash. The organizer's GitHub credential goes in a vault, a separate store for credentials, and each session attaches the vault through `vault_ids: [vault.id]` in `client.beta.sessions.create`.